# Worked example: two auto mode failures in a Claude Code session on Amazon Bedrock

A developer runs Claude Code on Amazon Bedrock in auto mode, which uses a classifier model to decide on actions.

**First failure.** An action is blocked with this text:

```text
Auto mode could not evaluate this action and is blocking it for safety — run with --debug for details
```

The classifier had answered, but its response was unparseable. She retries, and the action goes through, which is the usual outcome. For more detail she could have started `claude --debug`, repeated the action and read the debug log.

**Second failure.** Later a message says that a model `is temporarily unavailable, so auto mode cannot determine the safety of` a tool. She changes no settings, since a transient failure is unrelated to auto mode eligibility, and retries after a few seconds. Claude Code gives Claude the same message, and Claude usually makes that retry on its own. The retries keep failing, so she moves on to read-only tasks and plans to return to the blocked action.

Because the message comes back every time, she looks at the model it names. It matches the value she had set in `CLAUDE_CODE_AUTO_MODE_MODEL`, so she checks whether her provider serves that model ID. It does not. She can point the variable at an ID that is served or unset it, and she unsets it to use the default classifier model.

If the message still returned on each retry, the remaining Amazon Bedrock check would be whether her account can invoke the named model. A standard Amazon Bedrock model calls for confirming that the IAM policy allows invoking it, while a Mantle model ID calls for contacting the AWS account team.